`search_result` blocks, which hold your own text for Claude to cite, have two valid positions in the Claude Messages API. They can go inside a tool result, returned by one of your custom tools, or they can go directly in a user message as top-level content. The block has the same structure in both places:

```json
{
  "type": "search_result",
  "source": "https://docs.company.com/guide",
  "title": "User Guide",
  "content": [{ "type": "text", "text": "Important documentation..." }],
  "citations": { "enabled": true }
}
```